**Turning a posted bug report into work for Claude in Slack**

Suppose a teammate posts a bug report in Slack and you want Claude to handle it without your copying the details out. With Claude Tag, Claude can read a message that has been forwarded, so its contents need no retyping. Send it on to a channel where Claude is a member, and use the attached message to state the deliverable you expect along with a fallback for the case where it can't be produced. This handoff is simply Slack message forwarding, and it works for posted requests as well.